`business-pulse`, `job-post-builder` and `contract-review` are skills in Anthropic's Small Business plugin that list no required connector. `business-pulse` builds from whatever exists or from pasted data, `job-post-builder` is fully standalone, and `contract-review` has file upload as its primary mode. `report-builder` differs slightly: its connected path needs any one data source, though the skill is fully functional from a CSV/XLSX upload.